Summarizers for documents or podcasts can belong to either class that Claude Platform applies to offerings built on Claude, promptable or non-promptable. The non-promptable version summarizes whatever the end customer links to and does nothing else. In the promptable version, an end customer can put instructions in the file or episode, and Claude follows them. Instructions embedded in the content can therefore change the classification, provided that Claude acts on them in that product.